**How do I pass my admin token in cURL when registering an EFS bucket?**

*I've got an `org:admin` access token for the Admin API and I'm working on customer-owned storage for Enterprise Frontier Safeguards. Where in the request does the token actually go?*

It goes in the `authorization` header as a bearer token. Store it in the `ANTHROPIC_AUTH_TOKEN` environment variable and let the shell expand it. The header arguments for a cURL call look like this:

```bash
-H "authorization: Bearer $ANTHROPIC_AUTH_TOKEN" \
-H "anthropic-version: 2026-10-21" \
-H "anthropic-beta: efs-2026-10-01"
```

The last two lines are the version and beta headers that accompany each request when you set up customer-owned storage on Google Cloud Storage. Enterprise Frontier Safeguards (EFS) is in beta. The account that owns the token must have the admin role.